**I'm mapping dream failures in Claude Managed Agents to alert categories. Which `error.type` values mean we hit some limit, and can I treat the known values as a closed enum?**

Three values point at limits for a dream, the research preview job that rebuilds a memory store from past sessions:

- `timeout`: the pipeline ran past its runtime budget.
- `input_memory_store_too_large`: the input memory store is bigger than the pipeline's size limit.
- `memory_store_org_limit_exceeded`: your organization reached its memory-store cap while the pipeline was provisioning working storage.

Put `internal_error` in its own category, since it marks an unclassified pipeline failure.

Don't treat the set as closed. The documented list of dream errors is non-exhaustive, so give your mapping a default branch that handles any `error.type` it doesn't recognize.